**What can be done to a single organization invite**

Once an organization invite exists, the Anthropic TypeScript SDK's beta API can look it up or delete it, but has no `update` method for invites. Both available actions use `/v1/organizations/invites/{invite_id}`: a DELETE answers with an `InviteDeleteResponse`, and a GET answers with a `BetaOrganizationInvite`. Only the invite ID is passed, without a params object. The two methods are `delete` and `retrieve` on `client.beta.organization.invites`.

```ts
// client: SDK client
client.beta.organization.invites.delete(inviteID);   // DELETE
client.beta.organization.invites.retrieve(inviteID); // GET
```